**Q: We're modelling telehealth visits as FHIR Encounters. I believe the class code is VR. Can you confirm, and tell me which statuses an Encounter can have?**

`VR` is correct. In Anthropic's `fhir-developer-skill` (anthropics/healthcare repository), it displays as "virtual" and is used for telehealth. The skill lists it among four common Encounter.class codes, together with `AMB` (ambulatory, for outpatient visits), `IMP` (inpatient encounter, for hospital admissions) and `EMER` (emergency, for the emergency department).

Encounter.status takes one of nine values:

```
planned | arrived | triaged | in-progress | onleave | finished | cancelled | entered-in-error | unknown
```

The skill spells `onleave` without a hyphen, while `in-progress` and `entered-in-error` are hyphenated.